To test a commerce agent against hostile listings, the listings are supplied by an overlay applied at eval time or by a fake backend, following the commerce-evals skill. Every case where the agent should refuse is paired with one it has to serve, anything the project cannot yet support is given a skip reason, and the ids are real ones from the user's catalog. These rules govern the eval cases written by `/add-commerce-flow`, a commerce-builder plugin command from anthropics/commerce-agents.